Overnight programming at a community radio station is handled by claude-opus-5-6 with three functions: `queue_track`, `play_jingle` and `read_forecast`. Fearing a request for a function that doesn't exist, the developer wrote a fuzzy matcher that guesses the closest real name.

Strict tool use in the Claude API covers names as well as arguments. It is enabled by setting `"strict": true` at the top level of a tool definition. When the stop reason is `tool_use`, the `name` in a `tool_use` block is always valid, which means that it belongs either to a tool provided in the request or to a server tool.

The station's code can confirm that the stop reason is `tool_use` and then dispatch on the exact name. The same condition also guarantees that `input` follows the tool's `input_schema`.